**Q: How do I tell a Claude Managed Agents agent about a function that my own app will execute?**

Declare it as a custom tool in the agent's `tools` array. The entry has `type: "custom"`, a `name`, a `description`, an `input_schema` describing the inputs, and a `permission_policy` object beside the schema:

```json
{
  "tools": [
    {
      "type": "custom",
      "name": "get_weather",
      "description": "Fetch current weather for a city.",
      "input_schema": {
        "type": "object",
        "properties": {
          "city": { "type": "string", "description": "City name" }
        },
        "required": ["city"]
      },
      "permission_policy": { "type": "auto" }
    }
  ]
}
```

Note that the policy is an object with a `type`, which can be `always_allow` (the default), `always_ask` or `auto`. When the agent calls the tool, the session emits `agent.custom_tool_use`; your app checks its `evaluated_permission`, runs an allowed call and replies with `user.custom_tool_result`.